Jackie Vullinghs, a Partner at the venture capital firm Airtree, told Anthropic that the firm's biggest operational pain point before Claude Cowork was not access to information. The trouble was that the information was scattered across Google Workspace, Slack, Notion, Affinity, Sigma, Webflow, Typeform and Canva. Airtree had built ad-hoc dashboards, created new Slack channels and consolidated its reporting, yet pulling data and synthesizing insights across platforms remained slow and fragmented, according to Vullinghs.